A developer building a market research assistant lets Claude search the web for competitor news. Short questions come back with full reports, but broad ones sometimes stop partway through the searching, with no error and no final summary.

The first thing to inspect is `stop_reason`, the field on every successful Claude Messages API response that explains why generation ended. Web search is a server tool, meaning the API runs it instead of the developer's code. The API runs server tools inside a server-side sampling loop, and that loop has an iteration limit, which defaults to 10 iterations for each request. When the loop reaches the limit, the response arrives with `stop_reason: "pause_turn"`.

That value marks an unfinished turn, not a failure. The assistant should check for it and send a continuation request so that Claude can complete the research.